**Q: My understanding is that smb-onboard works out whether I'm premium or budget from my website but doesn't make up a dollar figure. Correct?**

Yes. In Anthropic's Small Business plugin, the smb-onboard skill's website research records price positioning as a category: premium, budget, or mid-market. The website-research reference describes that positioning as "inferred, not guessed as a number," so Claude is told to place the business in one of those categories and not to produce a price estimate of its own. The resulting positioning feeds the plugin's proposal and marketing skills.